**Why a direct message with `@Claude` can't use an authorization server connection**

A direct message with `@Claude` runs under the account of a person, which makes it a personal session in Claude Tag. A Slack channel is different: there Claude acts in an agent session. Only the second kind can reach an organization's APIs through an access token obtained from its OAuth 2.0 authorization server. The same restriction holds for all of Claude Tag's federated connections, which are limited to agent sessions.